A sports club's operations lead keeps asking who is on the coaching staff's Claude Enterprise team and wants a weekly email with the roster. The developer can build it from one Admin API call.

`GET /v1/organizations/rbac_groups/{rbac_group_id}/members` lists the members of a group, oldest first. It takes an Enterprise Admin API key with the `read:rbac_groups` scope and is not offered to Claude Console organizations. In the Python SDK:

```python
import anthropic

client = anthropic.Anthropic()

members = client.beta.organization.rbac_groups.members.list(
    "rbac_group_01UvWxYzAbCdEfGhIjKlMn", limit=100
)
for member in members:
    print(f"{member.user_id}: {member.email}")
```

Every entry has `type: "rbac_group_member"`, `rbac_group_id`, `user_id`, `email` and `created_at`, so addresses for the roster arrive without a second lookup. Only current members of the enterprise's organizations appear. A page can therefore hold fewer than `limit` entries while `has_more` is still `true`.